A claude.ai subscription or an organization's single sign-on (SSO) gets a Linux user into Anthropic's desktop app, with no difference from the way Windows and macOS users sign in. To reach that step after installation, the user either picks **Claude** in the application launcher or types `claude-desktop` in a terminal. Both open the Claude desktop app, whose Linux support is in beta.